A newly created login entry for a pet boarding app's agents arrived with a pile of permissions already attached. The developer, Ines, wants to know which to keep.

On the Keycloak client that represents a self-hosted Claude Managed Agents deployment, only `basic` stays. Ines opens the **Client scopes** tab and removes the rest. She also goes to the list's second page, where two more wait to be removed: `roles` and `web-origins`. Then, in the client's dedicated scope, she turns off **Full scope allowed**.

The list grows again later. For each scope of the MCP server that hosts the boarding tools, she creates a client scope and adds it to this client as optional. These steps are among those that make up for checks Keycloak doesn't run on workload authorization grants, so none can be skipped.